Upgrading the Anthropic CLI (`ant`) on Linux, WSL or macOS takes no special command: repeat the one-line install, which gets the newest release without sudo. When a chosen version is wanted instead of the newest, the version number goes at the end:

```sh
curl -fsSL https://platform.claude.com/install/ant.sh | sh -s X.Y.Z
```

Ending with plain `sh` gives the latest release. Both forms run the script at `https://platform.claude.com/install/ant.sh`.